`docker compose restart cma-server` is the command to run after editing server settings in a self-hosted Claude Managed Agents Compose stack that uses the mock sign-in provider. In that stack, make the edits in `compose.config.oidc.yaml`, not in `compose.config.yaml`, and then restart:

```bash
docker compose restart cma-server
```

Use a terminal where `COMPOSE_FILE=docker-compose.yml:docker-compose.oidc.yml` is exported. The mock provider is meant for throwaway data only.